The cloud team has sent Kwame a role identifier and told him that everything lives in Oregon's AWS region, `us-west-2`. As maintainer of a GitLab project for a mobile game backend, he now has the project's variables page open and is unsure which names the AI coding job expects.

For Claude Code GitLab CI/CD on Amazon Bedrock, a beta integration that GitLab maintains, two CI/CD variables are required. He adds them under **Settings** → **CI/CD** → **Variables**:

- `AWS_ROLE_TO_ASSUME` holds the ARN of the IAM role used for Amazon Bedrock access.
- `AWS_REGION` holds the Amazon Bedrock region, for example `us-west-2`.

No access key belongs on that page. The job passes `AWS_ROLE_TO_ASSUME` as the `--role-arn` of `aws sts assume-role-with-web-identity` and exchanges its OIDC token, minted by GitLab, for temporary AWS credentials at runtime.